**There's a `slab-manifest/` folder in the EFS bucket template. Which of Anthropic's roles can touch it?**

Looking at the ingest, read, maintenance, media-erasure and verify roles of an Enterprise Frontier Safeguards (EFS) customer-held Amazon S3 bucket, two have grants on `slab-manifest/` and its counterpart `safeguards-data/slab-manifest/`.

The read role can get objects and earlier versions (`s3:GetObject`, `s3:GetObjectVersion`) and list both (`s3:ListBucket`, `s3:ListBucketVersions`). It cannot change anything.

The maintenance role can read, write with `s3:PutObject`, soft-delete with `s3:DeleteObject`, and list with `s3:ListBucket`. That makes it the only one of the five that writes there.

Ingest, media-erasure and verify have no statement that covers either folder.